Each night a city library system hands Claude the day's patron emails as one bulk job through the Message Batches API. The library has 150 tools for holds, renewals, room bookings and fines. Assuming that bulk jobs can't look tools up on demand, the developer wrote a keyword script that guesses which definitions to attach to each email.

That script isn't needed, because the tool search tool can be included in Message Batches API requests. Tool search lets Claude search the tool catalog and load only the definitions it needs. Each batched request lists the search tool in `tools`, along with every catalog tool marked `defer_loading: true`:

```json
[
  {
    "type": "tool_search_tool_regex_20251119",
    "name": "tool_search_tool_regex"
  },
  {
    "name": "library_renew_loan",
    "description": "Renew a borrowed book or other item",
    "input_schema": {
      "type": "object"
    },
    "defer_loading": true
  }
]
```

The search tool itself stays non-deferred, since a request in which every tool is deferred returns a 400 error.